**Every request refused, yet no warning email arrived**

When all of an app's billed requests are refused and the customer's Admin and Billing members received no cap email, one explanation is an amount of $0 USD. That lowest value blocks everything and is exempt from the emails that Anthropic otherwise sends at 80 percent and again at the full amount. The customer can enter a higher whole-dollar figure in the Claude Console, with no practical ceiling after the app goes live. This amount is the app's spend cap in Linked billing, a beta feature of Claude Platform.